Shared-inbox triage is one of the middle-office operations use cases in Anthropic's guide "The AI Investment Firm". The operations team has an agent watch its shared mailboxes. That agent sorts and routes incoming requests and answers routine internal ones from the firm's systems of record. Anything close to its deadline is escalated to the team.